# How to read session context from a script that Claude Code runs

A script launched through Claude Code's Bash tool sometimes needs to know which session started it and at what effort level. Releases from May 2026 supplied both values through the environment.

**Step 1: Check the version.** Run `claude --version`. The session variable needs 2.1.132 or later, and the effort variable needs 2.1.133 or later.

**Step 2: Read the session ID.** Claude Code 2.1.132 (May 6, 2026) put `CLAUDE_CODE_SESSION_ID` into the Bash tool's subprocess environment. Its value matched the `session_id` passed to hooks, so a script's log lines can be joined with whatever a hook records for the same session.

**Step 3: Read the effort level.** Starting in 2.1.133 (May 7, 2026), Bash tool commands could read `$CLAUDE_EFFORT`, which holds the active effort level. Hooks received the same information in two ways: through that environment variable and through the `effort.level` field in their JSON input.

```bash
#!/bin/sh
# run-tests.sh, started by Claude through the Bash tool
echo "session=$CLAUDE_CODE_SESSION_ID effort=$CLAUDE_EFFORT" >> run.log
```

**Step 4: Do not count on inherited OpenTelemetry variables.** Claude Code 2.1.128 (May 4, 2026) stopped passing `OTEL_*` environment variables to its subprocesses, which covers Bash, hooks, MCP and LSP. As a result, an OTEL-instrumented app started with the Bash tool no longer picked up the CLI's own OTLP endpoint, the address that telemetry is exported to. A script that relied on that inheritance has to set its own telemetry configuration.